**Choosing a way to learn prompt engineering with Claude**

Someone learning to write prompts for Claude had two recommended options in an evaluation answer from the Claude Cookbook's retrieval augmented generation (RAG) guide, published July 2, 2024. A learner who wanted plenty of examples was served by the GitHub prompting tutorial. A learner who preferred something lighter could take the Google Sheets prompting tutorial instead.